A developer building a homework helper in Go wants Claude to hand arithmetic to real code instead of working it out in prose. She writes the request loop herself and wonders whether she must build tagged structs just to describe two numbers.

She doesn't. In a manual tool loop with the Anthropic Go SDK (`github.com/anthropics/anthropic-sdk-go/v2`), where the application runs each tool call itself, a tool is an `anthropic.ToolParam` whose input schema is a plain map:

```go
addTool := anthropic.ToolParam{
    Name:        "add",
    Description: anthropic.String("Add two integers"),
    InputSchema: anthropic.ToolInputSchemaParam{
        Properties: map[string]any{
            "a": map[string]any{"type": "integer"},
            "b": map[string]any{"type": "integer"},
        },
    },
}
```

`Name` takes a plain string, while `Description` is set through `anthropic.String`. Each key in `Properties` is one input, mapped to its schema. The `jsonschema` struct tags that generate schemas automatically are a feature of the SDK's beta tool runner, and this definition needs none of them.